**Sending a version, betas or a workspace ID when listing skill versions**

A request for a skill's versions on the Claude API can carry a version string, a list of beta values and a workspace ID as HTTP headers, and none of the three is marked as required. The version string travels in `anthropic-version`. The list, an array of AnthropicBeta values, travels in `anthropic-beta`. The workspace ID is a string sent as `anthropic-workspace-id`. These are the optional headers of the beta List Skill Versions endpoint.